A session cleaning up subtitles for a film archive was started with a $60.00 ceiling, and the project lead now says that $40.00 is the most she will approve. The developer wonders whether the job has to be restarted.

It does not. Claude Managed Agents (beta header `managed-agents-2026-04-01`) lets a session budget, the session's hard spend cap, be changed in either direction. Post the new `budget` to the session's own URL, with `amount` in cents:

```bash
curl -X POST https://api.anthropic.com/v1/sessions/$SESSION_ID \
  -H "Content-Type: application/json" \
  -H "x-api-key: $ANTHROPIC_API_KEY" \
  -H "anthropic-version: 2026-10-21" \
  -H "anthropic-beta: managed-agents-2026-04-01" \
  -d '{ "budget": { "type": "limit", "max_list_cost": { "amount": "4000", "currency": "USD" } } }'
```

One rule limits the new figure: it must exceed the list cost that the session has already consumed. At $18.00 consumed, a $40.00 cap qualifies. At $45.00 consumed, it does not. This request changes an existing cap; a budget can be added only at session creation.